Package managers and MCP servers can both stay allowed in a Claude Managed Agents cloud environment whose network access is otherwise limited. The setting is `networking: { type: "limited", allow_package_managers: true, allow_mcp_servers: true }`, placed beside `type: "cloud"` inside a `config` object. Add a `name` such as `"my-dev-env"` and the TypeScript request is complete. It is sent with `client.beta.environments.create`, whose result carries `environment.id`, a value prefixed `env_` that sessions later receive as `environment_id`.